Rovo Search and Rovo Chat are the two destinations named for Teamwork Graph connectors in one Claude marketplace listing. A developer who wants to build such a connector can turn to the plugin behind that listing, a Forge app builder skill bundle for Atlassian Forge workflows. Its name is Atlassian Forge Skills.